**Getting numbers without leaving the conversation**

Priya leads a customer success team, and most of her day happens in Slack. Whenever a question about numbers comes up, someone leaves the conversation, digs around in another tool, and returns an hour later with a screenshot. She wants the answer to appear where the question was asked.

Claude Tag fits this, because it answers data questions in the Slack thread itself. It does so in three ways. It can query a data warehouse (the database where analytics tables live, such as BigQuery or Snowflake) and post a chart, which requires a warehouse connection on the channel. It can post metric reports on a schedule. It can also build charts from the channel's history alone, with no connection. Priya starts any of the three by writing a Slack message that mentions `@Claude`.